A server certificate that you issue for a Claude Enterprise MCP tunnel can cover its routes in two ways: list every route's hostname, for example `docs.abc123.tunnel.anthropic.com`, or use the wildcard `*.<your-tunnel-domain>`. Its issuer must be a self-signed root CA (certificate authority) made in your certificate system and saved as `ca.crt`, signing it directly. In the "Your own server certificate" option, the resulting files are `tls.crt` and `tls.key`.